Some readers of an online course creator's emails click right away, while others open and do nothing, yet everyone gets the same next message. She wants the series to react. The email-sequence skill in the Marketing plugin, from Anthropic's knowledge-work-plugins repository, handles this with branching conditions, which it defines as alternate paths based on engagement. It gives two examples, where CTA means call to action. The first is "If opened email 2 but did not click CTA, send email 2b (softer re-ask) instead of email 3". The second is "If clicked CTA in email 1, skip email 2 and go directly to email 3". One path gives hesitant readers a gentler version of the request, and the other moves early clickers ahead. Claude defines such branches as part of the sequence logic.